**`inferenceGatewayBaseUrl` and bootstrap consent in Claude Desktop**

`inferenceGatewayBaseUrl`, when delivered by a bootstrap server (a server that supplies Claude Desktop's configuration remotely), was placed behind the `trustBootstrapDelivery` consent prompt in v1.28929.0 (2026-08-11). Under that change, each user was asked once to allow the gateway address before it took effect, and asked again if the address changed. The prompt was skipped in two cases: the bootstrap URL came from device management, or `trustBootstrapDelivery` was set to `true`.